# A pairing session: getting files out of a suspect agent's sandbox

Two operators of a self-hosted Claude Managed Agents server talk through a copy of a session's files before and after pausing its agent.

**Junior:** Once I pause the agent, the files stay where they are, right?

**Senior:** That depends on whether the session has a `/workspace` volume. Pausing ends the sandboxes of the agent's sessions, even the idle ones. A session without a volume keeps its files in the sandbox, so they are lost when the sandbox ends.

**Junior:** This one has a volume. How do I reach it?

**Senior:** While the container or pod is running, you can copy straight out of it. Otherwise, mount the volume, and make the mount read-only. We run Kubernetes, so look for `workspace-<sandbox-name>`. On a Docker Compose stack, the name would follow the pattern `<project>-ws-<session-id>`.

**Junior:** Does the copy tool matter?

**Senior:** Yes. Pick one that doesn't follow symbolic links. `tar` is a suitable choice.

**Junior:** The command finished. Am I done?

**Senior:** Two checks remain. First, scroll back and confirm that the copy printed no error. Second, list the archive and compare it with the files that you expected to find:

```bash
tar -tf workspace.tar
```

**Junior:** Everything is listed. I'll extract it into my project directory.

**Senior:** Create a new, empty folder and unpack it there instead.